# Decision Guide: What Kind of Sandbox Does a Security Scan Need?

These questions draw on Anthropic's guide "Using LLMs to secure source code," dated May 27, 2026, which covers scanning a codebase with Claude Opus. A sandbox isolates scanning agents and lets them run proofs of concept (PoCs) against the target.

**Is a representative sandbox practical?** If cloud dependencies, data stores or other real-world complexities make it impractical, Anthropic suggests starting with discovery, the step where models search the code for vulnerabilities. It says frontier models do this well from code analysis alone, and that several teams, including Anthropic's own, found it effective. The cost arrives at verification: findings cannot be proven with a PoC, so budget more time. A sandbox can be built later, once the volume of findings justifies it.

**Are unexploitable findings piling up?** A model scanning statically cannot check reachability or compensating controls. Teams whose sandboxes let the agent compile, run tests and detonate a PoC saw non-exploitable findings fall significantly.

**What will run inside?** Isolation should match the threat model.

| Workload | Recommended isolation |
|---|---|
| Discovery agent reading code | A container is fine |
| Target and its PoCs | MicroVM (like Firecracker) or full VM, outbound traffic locked down so nothing reaches production |

In every case, credentials (`~/.aws`, `~/.ssh`, `.env`) must never be available to the agent.

**What can be omitted from the environment?** Omissions cause errors in two directions. Excluding a dependency, like a queue or datastore, can hide bugs that may exist in production. Ignoring a production defense, like a web application firewall (WAF) or auth gateway, leads the model to report findings that production already mitigates. The sandbox has to be faithful enough to production on both counts.